**The Agent SDK and its three forms**

The Agent SDK exposes the machinery behind Claude Code: the same tools, the same agent loop, and the same context management. It comes as a CLI and as two language packages. The CLI form is `claude -p`, which suits scripts and CI/CD pipelines. The Python and TypeScript packages give full programmatic control, and they offer structured outputs, tool approval callbacks, and native message objects.

```bash
claude -p "What does the auth module do?"
```